**`privacy-legal` and `product-legal`**

`privacy-legal` is the Claude for Legal plugin for privacy triage, deciding among PIA (privacy impact assessment), DPIA (data protection impact assessment) and proceed. It also generates PIAs, reviews DPAs (data processing agreements) as controller or processor, responds to DSARs (data subject access requests), and includes a policy monitor that watches drift between policy and practice. `product-legal` adds launch review against house risk calibration, a marketing claims check, "Is this a problem?" triage for Slack questions, and feature risk assessment.